**What should my code check before running a risky tool call?**

*New to this. My Claude agent uses async tools on the Messages API, and payments need a manager's sign-off. Could Claude just pass something like "approved" as an argument?*

An argument from Claude shouldn't count as approval. With async tools, the sign-off call can sit at `status: "running"` while Claude continues with other calls, including the payment. Your application should refuse the risky call until its own records show that the approval or check passed. Where those records come from matters: fill them from the approver or the checking system itself. Don't fill them from anything that Claude sends, or from text that a tool passes on, such as an email claiming that the manager agreed.